Reading the complete text of a biomedical paper through Claude depends on whether that text is available in PubMed Central, known as PMC. When it is, the full-text content can be accessed. Searching for articles, pulling up abstracts and metadata, and locating related research are listed without that condition. All of these functions belong to the PubMed connector, which is offered in the Claude marketplace.